**Q: My understanding is that Claude for Government, Claude Code CLI and Claude for Microsoft 365 were all announced as generally available at the same time. Correct?**

Only one of the three was announced that way. Anthropic's article of September 30, 2026, titled "Claude for Government is now generally available," gave general availability to Claude for Government itself. The same article described the other two products differently, saying that Claude Code CLI and Claude for Microsoft 365 were "also now available in early access." So the date is shared, but the release stage was not. As of that announcement, Claude for Government had reached general availability, while Claude Code CLI and Claude for Microsoft 365 were offered in early access.